The CloudFormation template is what you copy from when hand-building IAM roles for Enterprise Frontier Safeguards (EFS, in beta) customer-owned storage on Amazon S3. Take each role's whole trust policy and its permissions, finding those of `transcripts` in `TranscriptsRolePolicy` and those of `review` in `ReviewRolePolicy`. In the trust policy, set the external ID to the value shown by **Your own tooling** in the Claude Console's **Connect storage** dialog, and change nothing else. In the permissions, replace the template's references with your own values, including your region and KMS key ARN.